When a Zoom user is shown a consent screen saying an app wants to view their meetings, profile and recordings, with Deny and Authorize buttons below, that list comes from the app's authorization URL. The app sent the user to `https://zoom.us/oauth/authorize` with `response_type=code`, a `client_id`, a `redirect_uri` and a space-separated `scope` value:

```javascript
authURL.searchParams.set('scope', 'meeting:read user:read recording:read');
```

Requesting scopes at authorization time in this way is how User OAuth and Device Flow work, per the Zoom plugin in the anthropics/knowledge-work-plugins repository.